Before approving a week of engineering time, a product manager at an online tutoring company asks what a chat assistant inside Zoom would actually do for tutors. He needs a short, concrete scope to put in the project brief.

The use case "AI-Powered Team Chat Bot with LLM Integration", part of the Zoom plugin in Anthropic's knowledge-work-plugins repository, sets out four goals for its Zoom Team Chat bot. The bot is meant to respond to natural language queries, meaning questions written in ordinary sentences. It is meant to be able to trigger the creation of a Zoom Meeting. It should be able to search and retrieve chat history. Finally, it is meant to provide intelligent assistance across Zoom products. The manager can copy those four items into his brief as the intended scope, with Claude or GPT supplying the language understanding.